Millennium's digital risk analyst, which the investment firm was co-developing with Anthropic as of August 2026, is described as an AI teammate. It is meant to work alongside Millennium's risk managers and under their supervision. Its intended jobs are to surface new risk insights and to form opinions on risk exposure across asset classes.